A project in Claude Cowork can be created from a role's offers folder, the folder on your machine that holds files such as the offer letter template. Doing so keeps your templates and tone attached. It is the suggested setup for people who run job offers regularly, for example from a folder like `Hiring / Senior-PM-Growth / offers`.